**The four jobs of a Claude Agent SDK deployment**

Spawn, route, lifecycle and persist are the four jobs that every Claude Agent SDK deployment has to perform, whatever the host:

1. **Spawn** a container when work arrives.
2. **Route** each request to the container that owns that session (a session is one conversation).
3. **Lifecycle**: kill idle containers and restart crashed ones.
4. **Persist** session transcripts so a restart doesn't lose the conversation.